Before escalating, a developer of a bookstore chain's stock-enquiry assistant wants a checklist. Anthropic says that her workspace isn't approved to use the company's bucket.

The response is `grant_required`, a 400 error from the Admin API attach request for External Storage, the customer-owned storage of Enterprise Frontier Safeguards (EFS, in beta). The steps run in this order:

1. Check that an Organization Admin has accepted the EFS and Enterprise Data Controls terms. Do this before contacting anyone at Anthropic.
2. Ask the Anthropic account team to have the workspace approved.
3. Send the attach request again.

Timing affects the third step. A new approval can take a short while to reach the API, so a request sent right after it is granted can still return `grant_required`. Sending it again is the right response, and the account team comes back in only if the error keeps happening.